When Claude Code fetches a plugin marketplace from a GitHub repository or another git repository, it looks for the marketplace file at `.claude-plugin/marketplace.json` by default. A repository that keeps the file there needs no extra field to locate it. For a different location within the repository, set the `path` field on the `github` or `git` marketplace source. A `github` plugin source, which fetches a single plugin rather than a marketplace, has no `path` field.